**Designing a retry loop for customer-billed requests**

A loop that resends every failed Claude API call wastes attempts under linked billing, the Claude Platform beta in which customers pay for your app's requests. Retry with backoff when the API couldn't confirm that it can bill the customer, waiting no less than `retry-after` says if that header is present. Stop when your organization's monthly spend cap is reached, because a resend fails even as a request billed to you. The retryable case is 503 `overloaded_error`, and the one to stop on is 429 `enforced_spend_limit_reached`.